**Q: What's actually inside the tool request Claude sends back on Bedrock? How do I know which function and which arguments?**

The request arrives as a `toolUse` part within the assistant message's content, and on Amazon Bedrock it carries three fields:

- `toolUseId` is a unique identifier. You'll need it later when you return the tool's result.
- `name` is the tool Claude wants to call, spelled exactly as it appears in the JSON schema you supplied.
- `input` is a dictionary of the arguments Claude wants passed to your function.

As an example, asking for the time can produce a `toolUse` part whose `name` is `get_current_datetime` and whose `input` sets `date_format` to `%H:%M:%S`. Your code uses `name` to choose the function and `input` to supply its arguments.